**The one tool you can't withdraw from an async conversation**

Retiring a slow tool while its call is pending is safe on the Claude Messages API, because the call's result can still be sent later. Newly introduced custom tools can be answered as `"running"` too. The wait tool is different. Once a request includes a running or late result, leaving the wait tool unavailable after the last message causes a 400 error. The blocks that make these changes alongside async tools are `tool_removal` for withdrawing and `tool_addition` for defining.